**Pre-flight checklist: before the first infrastructure-as-code run for Claude WIF**

Work through these items before infrastructure as code takes over Workload Identity Federation (WIF) for a Claude Platform organization. They assume an admin shell with an `org:admin` token exported as `ANTHROPIC_AUTH_TOKEN` and `ANTHROPIC_API_KEY` unset.

**1. Access is proven.** A short Python check builds the client with no arguments and prints the service accounts:

```python
import anthropic

client = anthropic.Anthropic()
for service_account in client.organization.service_accounts.list():
    print(service_account.id, service_account.name)
```

The SDK takes the access token from `ANTHROPIC_AUTH_TOKEN`. Inside an automated workload, the same code needs no exported token, because the SDK performs the federation exchange itself from the federation settings.

**2. The right CLI group is known for each resource.**

| Resource | `ant` CLI group | Python SDK |
| --- | --- | --- |
| Service accounts | `ant organization:service-accounts` | `client.organization.service_accounts` |
| Issuers | `ant organization:federation:issuers` | `client.organization.federation.issuers` |
| Rules | `ant organization:federation:rules` | `client.organization.federation.rules` |

**3. Existing resources are imported.** A colleague may already have used the **Connect workload** wizard in the Claude Console. List the issuers, service accounts, and rules that it produced through the Admin API, and import them into your infrastructure-as-code state. Do not create them again.

**4. Workspace memberships are accounted for.** A service account (`svac_...`) is the identity that federated tokens act as, and those tokens can act only in workspaces where the account is a member. The organization's default workspace needs no entry, since membership there is implicit. Every other workspace requires an explicit membership under `/v1/organizations/service_accounts/{service_account_id}/workspaces`, so record one for each non-default workspace that a workload needs.